Dozens of people at GitLab with more traditional software engineering backgrounds were able to work on AI features for the company's DevSecOps platform. Jessie Young, a Principal Engineer at GitLab, credited this to tooling that is approachable for someone with no machine learning background. The tooling Young meant, as told in Anthropic's customer story about GitLab's use of Claude, was Anthropic's developer tools and docs.